**Q: I read that fallbacks on refusal happen on the server. Our API provider doesn't support that, so I guess Java users in our position are out of luck?**

There is a client-side option for that case. Version 2.39.0 of the Anthropic Java SDK, released on 2026-06-09, added support for claude-mythos-5 and claude-fable-5, with support for server-side fallbacks on refusal. The same release added client-side fallbacks middleware, intended for API providers that do not support server-side fallbacks. The choice depends on the provider: use server-side fallbacks where they are supported, and the middleware in the Java client where they are not. Both need 2.39.0 or later.